Building a study helper for her biology students, a teacher who codes on weekends has Claude answer questions about one textbook chapter. Students ask several questions in a sitting, and the whole chapter travels with each one. She would like the chapter to be worked through once rather than every time.

Prompt caching does this in two stages. On the initial request, Claude processes the message and writes the computational work to a cache, a store of saved processing. On follow-up requests, when Claude sees the same content again, it reads that work from the cache instead of starting over. The first question therefore fills the cache, and later questions draw on it, running faster and costing less.

Two limits apply. The chapter text must match exactly each time, and the Claude Academy course "Claude with Google Cloud's Vertex AI" states that the cache only lives for 5 minutes.